A reliability engineer at a food delivery company has written detection rules for the scheduling agent, and none has tripped in months. He suspects that a compromise moving slowly enough would never break any one rule.

Anthropic's Zero Trust for AI Agents guide addresses this with continuous behavioral monitoring, which it says catches subtle compromises that evade rule-based detection. Its examples are gradual drift from memory poisoning, where corrupted stored context persists across interactions, and slow-acting supply chain attacks.

The guide's instruction is to define acceptable variance thresholds for agent behavior and flag deviations for review. Drift is measured against behavioral baselines established during controlled deployment, using indicators such as tool usage patterns, output characteristics, and decision distributions. The engineer decides how much variation is acceptable and sends anything beyond that for review.